**Q: I'm new to accounting ops. What know-how does Anthropic's Finance & Accounting plugin carry about preparing entries and doing recs?**

That knowledge sits in two of the plugin's six skills. The `journal-entry-prep` skill covers best practices for preparing journal entries, the standard accrual types, supporting documentation requirements and review workflows.

The `reconciliation` skill covers reconciliation methodology for three situations: matching the general ledger (GL) to a subledger, bank reconciliations, and intercompany reconciliations. It also covers categorization and aging of reconciling items.

Both skills belong to the Finance & Accounting plugin in Anthropic's GitHub repository anthropics/knowledge-work-plugins. The plugin assists with these workflows but does not provide financial, tax or audit advice, so a qualified financial professional should review outputs before they are used in financial reporting.